The `capacity-plan` skill in Anthropic's Operations plugin (knowledge-work-plugins repository) lists four common pitfalls in capacity planning. One is planning to 100% utilization, which leaves no buffer for surprises. Another is ignoring meeting load and context-switching costs. A third is not accounting for vacation, holidays and sick time. The fourth is treating all hours as equal, when creative work is not the same as admin work.